**Decision guide: reply or connection plan?**

The custom-connector skill in Anthropic's Claude for Manufacturing plugin divides its output between the chat reply and a file called the connection plan. The type of request decides what Claude is told to put where.

**Is it a plan or "how do we connect" request?** Then the decision-first layout applies. The reply gives, in order, the conditional recommendation per system with reasons, the honest connection status, three first questions labelled by who answers them, a short comparison of manual, export and API, and the path of the plan. It runs about 250 words before the comparison table, skips the tier-by-tier walk, and claims no check that the plan does not show.

**Is it a request to set up, build, map files, test a connection, or register or verify one, or a question about one system?** Then it is answered in full in the reply. The plan file still holds the ladder, meaning the ordered list of access options.

**Did the person ask for the field mapping, its transforms or the test results?** These are always in the reply, with the mapping onto the dataset's own column names, even when the reply also leads with a recommendation.

**Is the system Tier 1 or 2 (vendor or community MCP)?** Its setup steps stay in the reply because the admin acts on them.

**Is it ladder research?** It goes in `connector-output/connection-plan.html`, a single file saved over the previous run's. For each system it records every rung with the call that checked it, or *not checked* and why, plus what was ruled out, the sources and the proposed field mapping. A statement about the connector directory or installed connectors requires that the account's own connector listing was queried in that run; tools loaded in the session do not count.

**Can no file be written?** The plan is printed in the reply, below the comparison.